**Archive a Memory Store on a store that is already archived**

`POST /v1/memory_stores/{memory_store_id}/archive`, a beta endpoint of the Claude API, can be called on a memory store that was archived earlier. In that case it returns the store unchanged. A memory store is a named container for agent memories, scoped to a workspace. The first call archives it permanently, as archiving can't be undone, and any later call to the same endpoint with the same ID hands back the store as it stands.